A QA tester is told that her disk has no room, but her machine has two drives and the error doesn't say which. Her project drive is half empty. She runs a Claude Code version older than v2.1.309, where the message read:

```text
The command was not started: this computer's disk is full (ENOSPC), so the file that captures command output could not be created. Nothing ran.
```

The same form also appeared with `(EDQUOT)`. It named no directory, so she has to know where to look: the volume holding the system temp directory, such as `/tmp`, or the directory set in `CLAUDE_CODE_TMPDIR`. On macOS and Linux, `df -h /tmp` shows how full that volume is.

For `ENOSPC` she deletes unneeded files anywhere on that volume, and for `EDQUOT` her own files there. Then Claude reruns the command.